A freelance photographer, Oona, scanned the main job categories for Claude's app automation and did not spot her website builder or her scheduling tools. She assumed her setup was left out.

The Zapier connector's listing in the Claude marketplace has an additional line of supported apps beyond its job-by-job groups. It names Tally, Squarespace Forms, Wix, Gravity Forms, Webflow, Calendly, Buffer, RingCentral, Google Calendar, and Google Docs. If Oona collects inquiries through Squarespace Forms, takes bookings with Calendly and plans shoots in Google Calendar, each is named explicitly. These named apps are a small sample, since the listing says Zapier connects Claude to 10k+ apps, and the connector lets her see connected apps and sign in to new ones.